Sharing user data with a third party for AI training without disclosing it was treated as a §5 violation in a March 2026 Federal Trade Commission matter. For that reason, a review of a privacy policy or data processing agreement (DPA) involving AI training pathways should carry a flag for it. The matter is FTC v. Humor Rainbow/OkCupid, and both the description and the flagging instruction come from the Privacy Currency Watch in the privacy-legal plugin of Anthropic's claude-for-legal repository.